**Q: Enterprise-search plugin: same answer format for 3 hits and 40 hits?**

The format changes with the count. Anthropic's enterprise-search plugin, in the knowledge-work-plugins repository, includes a skill called knowledge-synthesis that combines results from several connected tools into one answer, and it scales its summarization strategy across three tiers. Small result sets (1-5 results) get no summarization, and Claude is told to present each result with context. Medium result sets (5-15 results) are grouped by theme, with a summary for each group. Large result sets (15+ results) get a high-level synthesis with the option to drill down. Three hits therefore fall in the small tier, and forty fall in the large tier.